**Your instruction file changed during a conversation**

An agent on Claude Mythos 5.2, which has preserved thinking, reloads its instruction files into `system` before each Claude API call. When the files change, so does `system`, and earlier thinking blocks fail the prefix check. The date or a mode placed in `system` causes the same trouble. The remedy is to stop changing `system`, mention new values in the latest turn, and append the developer's own instructions to `messages` as an entry with `role: "system"`, called a system message. If other people can edit the text, this approach is not the one to use.